Keeping `~/.pgpass`, the PostgreSQL password file, and the `GITHUB_TOKEN` variable away from commands that run in the Claude Code sandbox takes one `deny` entry for each:

```json
{"sandbox": {"credentials": {"files": [{"path": "~/.pgpass", "mode": "deny"}], "envVars": [{"name": "GITHUB_TOKEN", "mode": "deny"}]}}}
```

The entries sit under `files` and `envVars` in `sandbox.credentials`. They behave differently once filesystem isolation is switched off: the variable is still removed, but the file loses its protection, because denying a file belongs to the sandbox's filesystem layer.